The **Model** picker in Claude Tag admin settings offers the models the organization allows, such as Opus and Sonnet models. An individual member's own model access has no effect on the options. The picker also lists model families. When a scope (a channel, a workspace, or the whole organization) is set to a family, its Slack sessions start on the newest model of that family the organization allows. The scope moves to a newer one when the organization gets it, and nobody has to change the setting.